A Slack user who mentions the bot twice and expects it to recall the first exchange will find that it does not, if the bot runs Anthropic's quickstart bridge as shipped. Every @mention gets a new Claude Managed Agents session through `sessions.create`, so nothing is remembered from one turn to the next. This behavior is documented in `skill.md` for the Slack × Claude Managed Agents bridge, located at `managed-agents/slack` in the anthropics/claude-quickstarts GitHub repository.